**`--load-step-by` (MCP Inspector CLI)**

`--load-step-by` defines what each stage's level controls in a stepped or ramped MCP Inspector load run, one started with `--load-steps` or `--load-ramp`. It has two values. With `concurrency`, the default, a level is the number of calls in flight, and `--load-concurrency` is refused. With `rate`, a level is the number of calls started per second, carried by a fixed pool of `--load-concurrency` workers, and `--load-rate` is refused.

```bash
mcp-inspector --cli <server> --method tools/call --tool-name search \
  --tool-arg query=mcp --load --load-ramp 50:500:120 \
  --load-step-by rate --load-concurrency 200
```